Ines maintains a long-running agent service and notices that some clients open an encrypted tunnel through the sandbox proxy and then stall. She wants those stalled tunnels cleared without cutting off long downloads. Anthropic Sandbox Runtime (srt) does this with `network.tlsTerminate.handshakeTimeoutMs`, an integer from 100 to 600000 with a default of 10000. A tunnel to be terminated that has not finished its TLS handshake within that many milliseconds of its CONNECT is closed and its slot freed, including one whose client sends nothing. A tunnel past its handshake is never timed out by this setting, so the downloads are unaffected by it. Both `handshakeTimeoutMs` and `maxTunnels`, the cap on concurrently terminated tunnels, are read at each CONNECT, so she can change them with `updateConfig` for the tunnels that follow.